**Custom internal hostname and our own TLS cert for Claude Gateway on Cloud Run. How?**

Change the ingress value and put your own load balancer in front. In the Terraform module from anthropics/claude-code (`examples/gateway/gcp/terraform`), use:

```hcl
ingress = "INGRESS_TRAFFIC_INTERNAL_LOAD_BALANCER"
```

Then front the Cloud Run service with an internal Application Load Balancer. The module does not provision that load balancer, so you have to supply it yourself. This route is for the case where you want a custom internal hostname or your own certificate. With the default, `INGRESS_TRAFFIC_INTERNAL_ONLY`, the gateway keeps its `run.app` URL and a Google-managed certificate, and no load balancer is required.